# Choosing how to configure an Anthropic Java SDK client

An `AnthropicClient` is the object that a Java application uses to call the Claude API. The Anthropic Java SDK offers three ways to configure one through `AnthropicOkHttpClient`, and the choice depends on where your settings live.

**All settings are outside the code.** Call the static `fromEnv()` method. It takes its configuration from the system properties `anthropic.apiKey`, `anthropic.authToken` and `anthropic.baseUrl`, or from the matching environment variables `ANTHROPIC_API_KEY`, `ANTHROPIC_AUTH_TOKEN` and `ANTHROPIC_BASE_URL`.

```java
AnthropicClient client = AnthropicOkHttpClient.fromEnv();
```

**Your code already holds the key.** Use the builder and supply the key with `apiKey(...)`, without reading the environment.

```java
AnthropicClient client = AnthropicOkHttpClient.builder()
    .apiKey("my-anthropic-api-key")
    .build();
```

**Some settings are external and some come from code.** The builder has its own `fromEnv()` step, which loads system properties or environment variables and can be chained with manual setters. This suits a deployment that sets the base URL through `ANTHROPIC_BASE_URL` while the application passes the key itself.

```java
AnthropicClient client = AnthropicOkHttpClient.builder()
    .fromEnv()
    .apiKey("my-anthropic-api-key")
    .build();
```

All three snippets need imports for `com.anthropic.client.AnthropicClient` and `com.anthropic.client.okhttp.AnthropicOkHttpClient`.

A separate question is what kind of key you have. A personal or service account key that is scoped to the organization carries an extra step: set the workspace ID in the `anthropic-workspace-id` request header. That rule depends on the key's type and scope, so it applies whichever of the three configuration styles delivered the key.